When a patron walks into a virtual library workshop, Tomasz wants his Windows application to update the attendee list at once, and when the workshop window closes he wants those notifications to stop.

The Zoom Video SDK for Windows delivers events through a callback interface called `IZoomVideoSDKDelegate`, which declares methods such as `onSessionJoin` and `onUserJoin`. An object implementing it is attached to and detached from the main interface, `IZoomVideoSDK`, with two methods shown in the Zoom plugin's Windows API reference:

```cpp
virtual void addListener(IZoomVideoSDKDelegate* listener) = 0;
virtual void removeListener(IZoomVideoSDKDelegate* listener) = 0;
```

Tomasz passes his delegate pointer to `addListener` to register for callbacks and passes it to `removeListener` to unregister. Neither call gives him an error code to examine, because both return `void`.